Kenji administers sales systems for a medical-supply distributor. A rep has asked whether Claude can work with the team's customer records, and Kenji wants the exact names of the functions involved so he can list them in his internal notes.

The HubSpot integration for Claude, listed in the Claude marketplace, publishes its tools, the named functions it gives Claude. Five of them concern CRM (customer relationship management) records:

- `get_crm_objects`
- `manage_crm_objects`
- `search_crm_objects`
- `query_crm_data`
- `search_owners`

These belong to an integration that lets users search and update HubSpot contacts, companies, deals, tickets and campaigns without leaving Claude. Kenji's notes can show that four of the names contain `crm`, with the verbs get, manage, search and query, while the fifth is named for owners.